**Your own machine or AgentCore Runtime: comparing the two sandboxes**

The built-in tools of a Claude Managed Agents agent execute in a sandbox. On Amazon Bedrock (beta), that sandbox is either in your AWS account, on Amazon Bedrock AgentCore Runtime, or on a machine of your own. You pick one each time you create a session by setting `environment_id` to the sandbox's Amazon Resource Name (ARN). No environments API exists on Amazon Bedrock, so the ARN is what selects the sandbox.

| Question | AgentCore Runtime | Your own machine |
| --- | --- | --- |
| What goes in `environment_id`? | The ARN of the runtime or of one of its endpoints | The self-hosted environment ARN of your Amazon Bedrock project |
| Where can skills be? | Folders in the sandbox or in Amazon S3 | Folders in the sandbox |
| Where can a new session's files be? | In the sandbox or in Amazon S3 buckets | In the sandbox |

The choice affects skills and files because Amazon Bedrock has no Skills API, no prebuilt skills and no Files API. If your inputs are already in Amazon S3 and you want sessions to name them there, use AgentCore Runtime.

AgentCore Runtime gives each session its own container, and one caution comes with it. A tool call that waits for approval leaves the session waiting, without a time limit, until your client responds to the confirmation request or interrupts the session. A long wait can outlast that container and the files in it.

In Java the field is `environmentId`, in PHP `environmentID`, and in C# and Go `EnvironmentID`.